Because people compare angles poorly, bar charts should usually replace pie charts. A pie is acceptable only if two conditions both hold: the category count is under 6, and rough comparison counts for more than exact proportions. Donut charts improve slightly on pies but keep the same basic problems, so one KPI (key performance indicator) is the most they should display. This guidance is given by the data-visualization skill in the Data Analyst plugin of Anthropic's anthropics/knowledge-work-plugins repository.